**Q: I've been reading the list from Anthropic's Terraform webhooks data source as oldest endpoint first. That's the default, isn't it?**

It's the other way around. The `anthropic_beta_organization_webhooks` data source in the Anthropic Terraform provider (`anthropics/anthropic`, in public beta) has an optional `order` argument that sorts results by `created_at`, the time each webhook endpoint was created. It defaults to `desc`, which puts the newest endpoint first.

The argument is a String with two available values, "asc" and "desc". To get the oldest endpoints at the start of `items`, set it explicitly:

```hcl
data "anthropic_beta_organization_webhooks" "oldest_first" {
  order = "asc"
}
```